`QualityMonitor`, the C++ example class in the Zoom plugin for Claude's Windows Meeting SDK service-quality guide, counts a `ConnectionQuality` value as poor when it is `<= Conn_Quality_Bad`. `ConnectionQuality` is the enum that the quality methods return. In `CheckQuality()`, a video warning is printed if either the send or the receive video quality meets the test. A separate audio warning is printed if either audio direction meets it.

```cpp
// Warn if any quality is poor
if (videoSend <= Conn_Quality_Bad || videoRecv <= Conn_Quality_Bad) {
    std::cout << "[!] Video quality issues detected" << std::endl;
}
if (audioSend <= Conn_Quality_Bad || audioRecv <= Conn_Quality_Bad) {
    std::cout << "[!] Audio quality issues detected" << std::endl;
}
```